**Guaranteeing a result for every tool Claude requests (Python)**

Every `tool_use` block in a Claude API response should end up with a matching `tool_result`, whether the tool returned a value or raised. A returned value becomes JSON text through `json.dumps(result)`. A raised exception becomes `str(exc)` plus `"is_error": True`. Python code gets both outcomes by placing the call to `run_tool`, the application's dispatcher function, inside `try` and catching with `except Exception as exc`, once per block.

```python
for block in response.content:
    if block.type == "tool_use":
        try:
            result = run_tool(block.name, block.input)
            tool_results.append({"type": "tool_result", "tool_use_id": block.id,
                                 "content": json.dumps(result)})
        except Exception as exc:
            tool_results.append({"type": "tool_result", "tool_use_id": block.id,
                                 "content": str(exc), "is_error": True})
```